**`SubagentHandback` and the limits of the `tools` field**

`SubagentHandback` is the Claude Code tool that delivers a subagent's final report to the conversation receiving its result. It requires v2.1.271 or later and is provided only in auto mode, to most subagents other than forks. Under those conditions Claude Code supplies it even when the subagent definition omits it from `tools` or lists it in `disallowedTools`. The `tools` field has an opposite limit too: listing a tool that isn't available to subagents never grants it.